A travel-booking company runs its MCP tunnel for Claude Enterprise on Kubernetes with one default Helm install. To move to a different certificate setup, a platform engineer copies the existing settings for a second install and wonders how many pods it should get.

Changing the certificate option means running a second install beside the first, and the setting to choose for it is `gateway.replicaCount`. All installs together should total at most three tunnel clients (pods and hosts), or one can be refused. A default install has two, so the second install beside it uses `1`, which brings the total to three.

If three tunnel clients were already running, there would be no room. In that case the engineer first lowers one existing install's count and applies that change, then sets up the second install.